Fatima started logging in to Claude from Excel, saw a code appear in the side panel, and was pulled into a fifteen-minute call before she could finish in her browser. When she came back, the panel had changed.

In Claude for Government, the Claude for Microsoft 365 add-in (early access) signs users in through their default browser, and the short code in the pane is what they match against the browser page before approving. That code is valid for 10 minutes. Fatima's call outlasted it, so the pane now offers **Start over**. She selects it to begin signing in again, this time completing the browser steps within the 10-minute window.